**My parser reads `agent_name` off every thread message event on the main Claude Managed Agents stream to find the subagent involved. Is that the right field?**

Message events use direction-prefixed fields instead. On the primary thread, which is the session-level stream in Claude Managed Agents (beta), the two events look like this:

| Event | Meaning on the primary thread | Fields |
| --- | --- | --- |
| `agent.thread_message_received` | A subagent sent the primary thread's agent a report or question | `from_session_thread_id`, `from_agent_name`, `content` |
| `agent.thread_message_sent` | The primary thread's agent sent a subagent a task or follow-up | `to_session_thread_id`, `to_agent_name`, `content` |

Plain `agent_name` is what `session.thread_created` carries. Some SDKs change the casing: Java uses `fromAgentName` and `toAgentName`, for example, and Go uses `FromAgentName` and `ToAgentName`.